**Grade the end result or grade the tool calls? (Eval for a Claude agent.)**

Grade the end result whenever you can: run the real entry point and measure real outcomes. Grading tool calls is the fallback, and it applies only when a real run would be unsafe or unreproducible. Two situations qualify:

- The tools have real-world side effects, such as writing to databases, deleting files or sending emails.
- The tools depend on live external state that has changed since.

In those cases, stub the tools involved, meaning replace them with stand-ins. You can optionally have the stubs replay canned tool results. Then score the model's tool calls and its response text in place of the downstream effect.